**Q: My understanding is that on Claude Enterprise, artifact templates stay off until we deliberately opt in. We haven't approved Slides yet, so we can leave it alone?**

Not for Slides. Three artifact templates, Docs, Slides and Design, turn on by default for Enterprise plans on October 15, 2026. An Enterprise organization that doesn't want one of them should turn it off before that date, under Templates in Organization settings > Artifacts. On Team plans, all three are on by default.

Your assumption does hold for some other templates: Motion (beta) is off by default on Enterprise, and Sheets and Whiteboards (beta) stay off until an owner enables them. Data follows its own schedule and turns on by default for Enterprise on November 20, 2026.